**A spinner over an empty slide**

Teachers using a lesson-slide builder watch a spinner while Claude fills in a long tool call that holds the title, bullets and speaker notes for each slide. The developer fakes progress with a timer bar, and teachers have noticed that it means nothing.

Fine-grained Tool Streaming in the Claude API streams tool inputs as they are written. With it, the builder can place text on slides while the tool input is still arriving.

The feature comes with a duty on the client side: it has to handle invalid or partial JSON. A half-received input may stop in the middle of a bullet, so the developer's code must not assume that what it holds will parse. He catches parse failures, shows only what is usable so far, and confirms the feature's availability for his deployment.